Someone working in Claude Desktop on third-party (3P) who wants a more thorough answer, and accepts waiting longer and spending more tokens for it, can ask Claude to put more thinking into each response. The amount of thinking is called the effort level. Users select it themselves by opening the model picker and using the control labeled **Effort**.